**The `SessionMessage` type**

`SessionMessage` is the item type that `getSessionMessages()` returns in the TypeScript Agent SDK when it reads a past transcript. It has six properties. `type` is the role: `"user"`, `"assistant"` or `"system"`, the last only when `includeSystemMessages` is `true`. `uuid` identifies the message, and `session_id` names the session it belongs to. `message` is the raw transcript payload, typed `unknown`. `parent_tool_use_id` and `parent_agent_id` are each `string | null` and describe subagent origin; `parent_agent_id` requires Claude Code v2.1.202 or later.

```typescript
import { getSessionMessages } from "@anthropic-ai/claude-agent-sdk";

async function show(sessionId: string) {
  for (const msg of await getSessionMessages(sessionId)) {
    console.log(msg.type, msg.uuid, msg.session_id);
  }
}
```